`environments.processWork` is the IAM permission for the work-handling actions of a self-hosted sandbox worker on Claude Models on Google Cloud (Anthropic managed). It authorizes polling (`GET /v1/environments/{environment_id}/work/poll`) and updating a work item (`POST /v1/environments/{environment_id}/work/{work_id}`). It also authorizes POST requests to that work item path with the suffix `/ack`, `/heartbeat` or `/stop`, which acknowledge the item, send a heartbeat for it, or stop it. The permission is separate from `environments.update`.